A university IT group wants its help desk agent, on self-hosted Claude Managed Agents, to get OAuth tokens for a campus MCP server. On the same host and port, an older admin tool accepts any request that arrives from the campus network.

Workload authorization grants (beta) supply the tokens, but setting them up means allowing hosts and ports, and anyone who can save an agent or start a session can send MCP requests to any path there. An operator must never allow ports where a service trusts requests from the operator's network.

Before allowing hosts, the operator has the authorization server's owner and the MCP server's owner both confirm that no port needed for grants has such a service. The campus MCP owner can't confirm that, so the standard setup steps don't cover this case and the operator stops. The documentation in the release's archive describes other ways to protect the service.